**Why `/autofix-pr` can stop before any cloud session exists**

An IP allow list, a single sign-on requirement, or a Microsoft Entra ID Conditional Access policy in your GitHub organization can each keep Claude out of a repository. Claude Code finds this out early: when you enter a command like `/autofix-pr` that starts a cloud session, it tests Claude's access on GitHub ahead of creating the session. On a refusal it halts and tells you which policy is responsible, so you can get that changed and then rerun the command. This situation is the error case "A GitHub organization policy is blocking Claude".